An Android app that embeds a Zoom meeting can ask two questions about AI Companion, Zoom's AI meeting features: whether it is enabled, and which features are available. In the Zoom plugin's AI Companion Integration guide (anthropics/knowledge-work-plugins), `isAICompanionEnabled()` answers the first and `getAvailableFeatures()` answers the second with an `AICompanionFeature[]`. Both methods belong to the class that Zoom's native Meeting SDKs for Android, iOS and Desktop use for these controls, `InMeetingAICompanionController`.

```java
InMeetingAICompanionController aiController = 
    ZoomSDK.getInstance().getInMeetingService().getInMeetingAICompanionController();

boolean isEnabled = aiController.isAICompanionEnabled();
AICompanionFeature[] features = aiController.getAvailableFeatures();
```